An insurance brokerage wants an assistant that clicks through an old quoting program and fills in forms on carrier websites. Its developer already calls Claude through Amazon Bedrock's `bedrock-runtime` endpoint and wonders whether the work must move elsewhere.

It can stay on Bedrock. Two toolsets fit these jobs: computer use and browser use. On `bedrock-runtime`, both are offered through the InvokeModel API, on select models only. The two share one set of supported models, so a model that accepts one also accepts the other.

A toolset is turned on by adding an entry to the request's `tools` array. The entry's type is `computer_toolset_20260801` for computer use and `browser_toolset_20260801` for browser use. Before building, the developer should confirm that the chosen model is listed for Amazon Bedrock (`bedrock-runtime`) in the browser use tool's availability list.